A script that relies on pandas can work under one Python version and find the library missing under `python3.12` in the same Claude Managed Agents (beta) `cloud` sandbox. The cause is that common libraries are set up for a single interpreter. An agent that wants NumPy, pandas, or Matplotlib, or the document libraries pypdf, python-pptx, python-docx, and openpyxl, with no install step should run its code with `python3`, which is the default version 3.11.